**Worked Example: An Online Shop Plans Its Email With Email Marketing Skills - Automations.app**

Suppose that the owner of a small online shop wants to plan an email program and has no Poptin account. Poptin's plugin in the Claude marketplace, Email Marketing Skills - Automations.app, describes skills that match each stage of this hypothetical project.

1. **Gathering addresses.** The shop first needs a way for visitors to subscribe. Designing signup forms and lead capture popups, the prompts that invite a visitor to leave contact details, is among the plugin's listed functions.

2. **Mapping flows.** A flow is a sequence of emails for a particular situation. The owner can have the skills map a welcome flow for new subscribers, an abandoned cart flow for unfinished purchases and a win-back flow for lapsed customers.

3. **Writing the messages.** For regular updates and for sales announcements, the skills draft newsletters and promotions.

4. **Dividing the list.** The skills group subscribers by behavior, which gives the owner a basis for choosing who receives which message.

5. **Planning a comparison.** If the owner is undecided between two versions, the plugin plans A/B tests, in which two variants are compared. Its listing covers tests for ecommerce, which fits this shop, and also for SaaS, or software as a service.

The missing account is no obstacle to the planning and drafting here, because Poptin's listing says that no Poptin account is needed to plan or draft. The same listing warns that the skills may bring up the publisher's offerings, either by suggesting Poptin's free signup or by mentioning its paid plans, so the owner could meet such a suggestion along the way.